Name-lookup search boxes on Claude Enterprise find items such as projects, artifacts, or members by name, both on the web and in the apps. These boxes send the typed terms in the request URL. For an organization with a customer-managed encryption key (CMEK), the consequence is that the terms might be recorded in logs outside your key.